**The Diff tool setting for Claude Code in JetBrains IDEs**

**Diff tool** is an entry in Claude Code's `/config` menu, backed by the `diffTool` setting, that decides where code changes are displayed. The value `auto` shows diffs in the JetBrains IDE's diff viewer, and `terminal` keeps them in the terminal. The entry is listed only while Claude Code is connected to the IDE. Either run `claude` from the JetBrains terminal or, from an external terminal, run `/ide` before opening:

```text
/config
```